A construction software vendor runs a weekly export of sessions from employees' computers. One giant session fails even when read from its first message forward, and the exception halts the whole batch.

When an oldest-first request to the Claude Compliance API endpoint `GET /v1/compliance/apps/sessions/local/{session_id}/messages` returns a 400 with `error.details.error_code` set to `transcript_page_read_limit_exceeded`, retrying is not the answer. The exporter should handle it in four steps:

1. Keep the pages of that session it has already read.
2. Record the session as incomplete.
3. Carry on with the remaining sessions in the export.
4. Save the `request-id` response header from the failed call.

The team then contacts its Anthropic representative and supplies that `request-id` value. Oldest first means a request with `order=asc` or no `order` parameter, which is also the fallback when a newest-first `order=desc` read produces the same code.